Might the agent have revealed a third-party service key before you decided to stop it? An interrupt cannot take back what a Claude Managed Agents (beta) agent already sent, so the key needs separate attention. On Claude Models on Google Cloud (Anthropic managed), cutting Google Cloud access does not even end the session, which keeps running until the Managed Agents stop steps are used. Send `user.interrupt` first. Then, as part of the same stop steps, go to the service that issued the key and rotate it there.